`additionalContext` is the field that a `UserPromptSubmit` hook in the Claude Agent SDK for Python returns to inject context. The hook, a callback fired whenever a user message is about to be sent, places the field inside `hookSpecificOutput` next to `hookEventName`:

```python
return {
    "hookSpecificOutput": {
        "hookEventName": "UserPromptSubmit",
        "additionalContext": "MEMORIES FROM PREVIOUS SESSIONS:\n- [preferences] User prefers bullet points...",
    }
}
```

The SDK weaves that text into the system context before the message goes out, so the model sees it as if the user had said it this session.